Someone on the mobile team edited one of the agent's skills on Tuesday, nothing checked the edit, and by Friday the agent's output was noticeably worse. The team lead wants such edits tested before they land. Anthropic's AI-native SDLC playbook says the agent eval suite, a set of prompts with checks defining acceptable results, should run non-interactively in CI on a schedule and on any change to CLAUDE.md, skills or hooks. The stated reason is that this configuration steers the agent and deserves the regression testing that code gets. The pass-rate threshold is enforced as a merge check, so a skill change that drops the pass rate gets reviewed before it merges. Runs are logged so results can be compared over time, and the team that owns the configuration change approves it.